# Claude Tag: How Claude Takes On Work in Slack

Claude Tag is Claude working inside a Slack workspace. Every interaction follows one pattern: a person mentions `@Claude` with a task, Claude works on it in that thread, and Claude posts the result in the same thread. The person asking has nothing to install or configure. If `@Claude` is in their channel, they can use it, unless an admin has restricted who can invoke Claude.

A first request might look like this:

```text
@Claude learn what you can about my role from this workspace, then tell me three tasks you could take off my plate this week.
```

## When the mention is needed

In a channel, the `@Claude` mention guarantees a response. Two places reach Claude without one. In a one-to-one DM, every message goes to Claude. In a thread that Claude is already part of, Claude reads every reply, so follow-up instructions can be written as ordinary replies.

## What happens after the request

A working indicator appears at the bottom of the thread when Claude picks the task up. A task with several steps also gets a checklist, which Claude updates as it works. Long tasks can take a minute or more before the first reply, so a quiet thread under the indicator means Claude is working rather than stuck.

The work does not depend on the requester's Slack window staying open. Claude Tag tasks run in the cloud, which means a person can hand over a task, close Slack, and Claude keeps working on it.